**When in the invite lifecycle is a seat taken?**

*We bought a fixed number of Claude Enterprise seats across tiers. I want to invite next month's hires now via the Admin API, on the theory that nothing is used until they click accept.*

That theory is wrong for a plan that draws members from a finite pool of purchased seats. The seat is consumed while the invite is still `pending`, before anyone accepts.

You also cannot pick which seat is used. The create-invite endpoint has no seat or tier parameter, and the seat comes automatically from the lowest tier that has availability. It goes back to the pool in three cases: you withdraw the invite, the invite expires, or the member is removed later. If no seat is free, creating the invite fails with a 400 error.